Still available, superseded by a newer Opus model, and safe from retirement before July 24, 2027: that combination describes Claude Opus 5, whose Claude API model ID is `claude-opus-5`. The earliest retirement date falls exactly one year after the model's release on July 24, 2026. A team planning its roadmap can keep using the model for now while it considers Claude Opus 5.6, the current Opus model. The status label that Anthropic gives Claude Opus 5 at this stage is Active (legacy).